The developer of a spreadsheet-formula helper has learned to avoid second opinions on finished answers, since each extra checking pass multiplies what every reply costs. She now wonders whether letting the helper consult something for guidance partway through a hard question breaks the same rule.

It doesn't. In Claude Managed Agents (beta), an advisor is something that the agent consults mid-turn, while it is working on a reply. Using one is a separate design choice and is not counted as an extra pass over the answer.

What a one-question-at-a-time agent should avoid is different: a roster (list of subagents) of additional solvers, checkers, voters or auditors that redo or grade the same answer, and client-side re-check loops, second sessions or model calls doing that job. She can leave all of those out and decide about an advisor on its own merits.